# Upgrading Claude API Web Search from `web_search_20250305` to `web_search_20260209`

Changing the `type` string on the web search tool changes more than a date. Four behaviors differ, and the `_20260209` version of web fetch changes in the same ways.

**1. Results pass through dynamic filtering.** The `_20260209` and later versions run code execution internally to filter search results. Your `tools` array needs no new entry for this: when filtering runs, the API provisions code execution for the request, and both tools share one execution container. If your request already includes a `code_execution` tool, move it to `code_execution_20260120` or later, since older versions are rejected next to these web tools.

**2. The default caller changes.** A tool's `allowed_callers` field says how it may be invoked: by Claude itself (`"direct"`), from within a code execution container (such as `"code_execution_20260120"`), or both ways. Earlier web tool versions default to `["direct"]`. The `_20260209` versions default to the code execution caller alone.

**3. Model support matters.** A model without programmatic tool calling can use the `_20260209` versions only with `allowed_callers: ["direct"]`. Leave it out and the API answers with a validation error telling you to set it.

**4. Zero Data Retention (ZDR) eligibility is no longer the default.** Dynamic filtering depends on code execution, so `_20260209` and later versions are not ZDR-eligible as they come.

One setting resolves both the third and fourth points:

```json
{
  "type": "web_search_20260209",
  "name": "web_search",
  "allowed_callers": ["direct"]
}
```

With it, only direct calls reach the tool, the internal code execution step is skipped, and dynamic filtering is turned off.